**Q: I keep seeing `isError` in my MCP tool results. What is it, and does it matter if I'm already sending a clear error message?**

It matters. Each result from an MCP tool includes a field called `isError`, which is true when the tool failed. A failed result needs two things, and neither one replaces the other:

1. `isError` set to true. Otherwise, your error message looks like a successful answer.
2. Your error message. Otherwise, Claude has to guess what went wrong.

A well-written message delivered without `isError` set to true therefore covers only half of the job, and the flag with no explanation covers the other half. In version 2 of the MCP Python SDK, `raise ToolError("...")` handles both at once.